**I assumed every tool needs an `input_schema`, so I started writing one for Claude's bash tool and wanted to add a working-directory field. What should the schema look like?**

Leave it out. The Claude API bash tool (`bash_20250124`) is schema-less: you supply no `input_schema`, because the description of its inputs is built into Claude's model. That built-in schema can't be modified, so an extra field such as a working directory can't be added to it. Your definition needs only `type` and `name`, as in `{"type": "bash_20250124", "name": "bash"}`. The inputs Claude sets are `command` and `restart`. For your directory case, the bash session your application keeps alive already holds the working directory from one command to the next.